**Q: I work in operations and never touch a terminal. A developer friend raves about Claude Code doing whole jobs on its own. Is there anything like that for someone like me?**

Yes, that is what Claude Cowork is for. Cowork takes the agentic capabilities of Claude Code and applies them to knowledge work beyond coding. It runs on the same agentic architecture that powers Claude Code, and you don't need a terminal to use it.

"Agentic" here means that Claude takes on a complex, multi-step task and carries it out for you, instead of replying to one prompt at a time. You describe the outcome you want, step away, and come back to finished work such as formatted documents, organized files or synthesized research. Cowork requires a paid Claude plan.